**Fetching the current allowed IPs and writing back a new list**

To retrieve the set of IP addresses your organization allows and then overwrite it from code, use the Admin API's IP allowlist capability. It launched as a beta on December 9, 2026 and works whether the organization is on the Claude Console or on Claude Enterprise (claude.ai). Claude Enterprise administrators saw one more change on that date: Security center stopped being a beta.